**I research accounts every week in Claude Cowork. How do I keep my context from one round to the next?**

I already keep a working folder with call notes, filings and account docs, and I point Claude at it. Since this is recurring work, I want my instructions to stick around with those files.

**Answer:** Create a project from that folder. The working folder is the folder on your machine that Claude reads from and writes the finished brief to. Turning it into a project in Claude Cowork keeps three things attached: your notes, your instructions and memory. This step is meant for people who research accounts regularly, which describes your weekly routine.